A used car comparison service tries to let Claude open only links that came from web search. After the edit, every request fails outright. The developer had listed `web_search` under the key meant for the app's own tools.

Filters in the `url_sources` parameter of the Claude API's web fetch tool hold a `tools` list of `tool_reference` objects. Each name must match a tool in the request's `tools` array, and the kind must fit the key: a client tool for `client_tool_results`, or a server tool (`web_search` or `web_fetch`) for `server_tool_results`. Otherwise the request fails with an error. The corrected filter goes under the server key:

```json
{
  "tools": [
    { "type": "web_search_20250305", "name": "web_search" },
    {
      "type": "web_fetch_20260318",
      "name": "web_fetch",
      "url_sources": {
        "server_tool_results": {
          "type": "only",
          "tools": [{ "type": "tool_reference", "name": "web_search" }]
        }
      }
    }
  ]
}
```

The other two keys still default to `"all"` until set to `"none"`.